For building interactive visual applications directly inside Claude, and in particular for making interactive diagrams with a hand-drawn look, the Claude marketplace carries a dedicated listing. The diagrams are created in Excalidraw, and the plugin that makes this possible is simply named Excalidraw. According to the listing, it is the official Excalidraw MCP app.